**Running a command to completion from a Claude Code mod**

When a Claude Code mod wants a command's exit code and output after the command finishes, it passes the program and its arguments as a list, with no shell involved. A failing command still produces a normal result, so the mod checks `exitCode` and reads `stdout` or `stderr`. Two cases reject instead: the program could not start, or it was still running when the timeout passed (30 seconds by default). For that reason the call belongs inside `try` and `catch`. The method is `$.process.run`, part of the mods API that hooks receive as `$`.

```javascript
try {
  const result = await $.process.run(['git', 'status'])
  if (result.exitCode !== 0) $.ui.toast(result.stderr)
} catch (err) {
  // could not start, or timed out
}
```